**Two numbers behind reminding a Haiku executor**

Roughly 7 percentage points and 98 percent are the figures Anthropic measured for one executor model using Claude's advisor tool (beta), which lets an executor consult a more capable advisor model mid-generation. The first is the improvement in task pass rate after the executor got a reminder to seek advice. The second is the share of attempts, reminded at turn 2, that called the advisor straight away. Both belong to Claude Haiku 4.5, the executor that benefited from this reminder, known as the mid-conversation nudge.